A training coordinator at a logistics company is blocking out calendar time for dispatchers who are learning Claude Cowork. He needs to know how many tests they will face, how long to allow, and whether anything marks the end.

The Claude Academy course "Introduction to Claude Cowork" has just one quiz. It is titled "Quiz on Claude Cowork", is labeled "Quiz 1 of 1", and is listed at 8 minutes. The quiz sits in the "Check your understanding" section and comes right after the lesson "Wrap up and next steps". The item that follows the quiz is the completion badge. The coordinator therefore schedules a single slot of about 8 minutes for testing at the end of the course, and tells the dispatchers that the completion badge is next once they have taken the quiz.